**Creating a Cloud KMS key for EFS**

`gcloud kms keyrings create` and `gcloud kms keys create` make the optional encryption key for a platform that offers Enterprise Frontier Safeguards (EFS, in beta) on Claude models on Google Cloud. One key can serve several EFS regions, which are groups of endpoints named `us`, `eu`, and `global`. Choose a `LOCATION` that fits your data residency rules, and give the key the `encryption` purpose and `hsm` protection level:

```bash
gcloud kms keyrings create KEY_RING \
  --project=KEY_PROJECT_ID --location=LOCATION

gcloud kms keys create KEY \
  --project=KEY_PROJECT_ID --keyring=KEY_RING --location=LOCATION \
  --purpose=encryption --protection-level=hsm
```